**Q: Surely the `release` line belongs only in the server's values file? I left it out of `cma-values.yaml` for the sandboxes chart of self-hosted Claude Managed Agents on GKE.**

Both files need it. The sandboxes chart also refuses `helm upgrade` without `release`, so copy the line from `cma-server-values.yaml`. The file also sets the platform, registry and egress values. Substitute your version, registry and API endpoint address:

```yaml
platform: gke
release: 1.2.3
image:
  registry: us-docker.pkg.dev/my-project/cma
egress:
  mode: publicInternet
  clusterCIDRs:
    - 203.0.113.10/32
  cmaServer:
    pods:
      namespace: cma-server
      matchLabels:
        anthropic.com/role: server
    port: 8400
```

With `publicInternet`, sandbox code can send any data it can read to the public internet, so pick a narrower mode before installing if agents handle sensitive data or untrusted content. From the release archive's top directory, install with:

```bash
helm install cma kubernetes/chart --namespace cma -f cma-values.yaml --wait
```